An HTTP 400 response reading "Invalid state" from the Zoom plugin's Express.js OAuth example means the `state` query parameter that came back from Zoom did not equal the random string stored in the user's session. That string serves as CSRF protection, and the comparison runs before any attempt to trade the authorization code for a token:

```javascript
if (state !== req.session.oauthState) {
  return res.status(400).send('Invalid state');
}
```

These lines sit near the top of the `/auth/zoom/callback` route, which the plugin's authentication guide in Anthropic's knowledge-work-plugins repository uses to handle Zoom's redirect.